A report-writing tool produces long technical documents with Claude. Its hand-written retry sends declined requests to another model and redeems fallback credit, which avoids paying for a second cache write. The team then turns on Resumable Messages and wonders whether the retry code still holds.

It needs two changes. A refusal on the Claude API is a response with `stop_reason` set to `refusal`, returned when a safety classifier declines a request. With Resumable Messages turned on, a refusal leaves the interrupted block out of `content`, so the tool shouldn't expect to find the half-written block there.

The refusal can also return a token for resuming on another model. That token replaces the fallback credit token, so code that looked for the credit token should handle the resume token instead. A token can be returned but isn't promised, so the tool should allow for its absence.